Libraries, proxies and gateways are code that other people's Claude API requests pass through. Any rewrite such code makes is a change to the caller's conversation history. On models with preserved thinking, a change to the system prompt, tools or an earlier message can invalidate later thinking, so the request fails the prefix check and can get a 400 error. The caller is badly placed to respond, since they might be unable to see the rewrite or to fix it.